**Explaining the same team conventions over and over**

Noor runs marketing operations and keeps a snippet file of background: campaign names, who owns what, how reports are laid out. She pastes it in whenever she asks Claude for help in Slack, and she wonders whether colleagues in other channels must do the same.

Claude Tag has memory for this, and it works at two levels. Claude keeps notes for each channel. It also saves workspace notes from public channels, and those are read in every channel in the workspace.

For Noor, notes kept for her marketing channel belong to that channel. A workspace note that Claude saved from a public channel travels further: it is read when someone in the sales or finance channel of the same workspace works with Claude Tag.